Once your standalone Claude Science app work has been added to Claude, you can get your own copy of most of its files, though some types, such as `.exe` and `.js`, aren't downloadable. Either claude.ai or the Claude desktop app works for this. Inside the project you'll see **Files** or **Context**; pick the one shown, open the file you want, and select the **Download** icon.